**Paging with `next_page` in List Plugin Marketplaces**

`next_page` is the pagination token in a List Plugin Marketplaces response, and it is either a string or null. Sending its value as the `page` query parameter of the following request retrieves the next page of marketplaces:

```bash
curl "https://api.anthropic.com/v1/organizations/plugin_marketplaces?page=page_MjAyNi0wOS0xNlQxNDowNTowOVo" \
    -H 'anthropic-version: 2026-10-21' \
    -H "Authorization: Bearer $ANTHROPIC_API_KEY"
```

The endpoint is part of the Plugins API, which is restricted to Claude Enterprise organizations.